For a beginners' workshop, an instructor named Sofia wants a Python script that has Claude Code create starter files while she talks, with no stops for approving file changes. Two settings in the Claude Agent SDK for Python cover this, and both go into `ClaudeAgentOptions`:

```python
import anyio
from claude_agent_sdk import query, ClaudeAgentOptions

options = ClaudeAgentOptions(
    allowed_tools=["Read", "Write", "Bash"],  # auto-approve these tools
    permission_mode='acceptEdits'  # auto-accept file edits
)

async def main():
    async for message in query(prompt="Create a hello.py file", options=options):
        print(message)

anyio.run(main)
```

The `allowed_tools` list auto-approves the Read, Write and Bash tools, and `permission_mode='acceptEdits'` auto-accepts file edits. The list grants approval only. Other tools in the Claude Code toolset stay available and fall through to `permission_mode` and `can_use_tool` for a decision, and `disallowed_tools` is what blocks a tool.